A coding-agent startup runs an agent in a sandbox for each customer, and the agent calls Claude itself. The founders don't fully control what that code does, so they dislike giving it a credential that can charge any customer.

Linked billing (beta, Claude API), where customers pay through their own Claude organization, offers a narrower credential: the customer's own access token, which can bill only that customer. Code that the vendor doesn't fully control is one reason to bill this way. Wanting every billed request to use the customer's own token is the other.

Either reason means turning on **Offline access**, the app setting for refresh tokens, which get new access tokens without asking the customer again. A back end that bills only with the operator service account's own credential leaves **Offline access** off.